# Decision Guide: Where May the Data Come From?

In Anthropic's Small Business plugin (repository anthropics/knowledge-work-plugins), the file `small-business/shared/tenant-scope.md` holds four plugin-wide rules. They start from the position that a connected document store, such as Google Drive, M365, Notion or Dropbox, is not the owner's by default. This guide covers rules two to four, sorted by the situation a skill faces.

**Is a data connector missing?**
A skill may need an opportunity feed, a CRM or a ledger that is not connected. Rule three forbids substituting a document store. Claude is directed to one of these instead:

- web research, where a public source exists;
- an upload;
- a question to the owner.

Looking in Drive for something similar is excluded.

**Does the task need a file from the owner's store?**
Rule two, "Search by name, never browse," controls the query.

| Approach | Allowed |
|---|---|
| Query with the business name | Yes |
| Query with the program or project name | Yes |
| Query with the exact file name the owner gave | Yes |
| "Recent files" as a discovery path | Never |
| Unscoped folder listing as a discovery path | Never |

**Was something read from a store that turned out not to match the owner?**
Rule four requires discarding it, and summarising it is not an alternative. When the read came before anyone noticed the mismatch, Claude has three instructions: say so, remove the material from the working set, and keep all of it out of any deliverable.